An operations manager at a health plan finds the running messages during reviews a little chatty and asks what purpose they serve before she suggests trimming them. Those messages come from the Intake & Assessment subskill of Anthropic's Prior Authorization Review skill, which has Claude announce each MCP connector or WebFetch call beforehand and summarize the findings afterward. The subskill gives four reasons. The notifications create an audit trail of all data sources. They show the thoroughness of the review process. They make decision-making transparent. And they highlight MCP capabilities to the user, MCP connectors being the NPI, ICD-10 and CMS Coverage services that the subskill calls. The messages are therefore part of how the review records where its information came from.